**The virtual machine behind Cowork on Windows**

Claude Desktop, when connected to Claude for Government, includes Cowork, an agentic workspace in which Claude carries out tasks. On Windows, the shell commands that Claude issues during a Cowork task run inside a dedicated virtual machine, and the app manages that machine on each device. A second feature depends on it as well: Advanced file analysis in Chat uses the same virtual machine. Users install nothing for either feature, but every device has to be able to start the machine, which makes it a concern for the team that manages the fleet.

Two of the conditions for starting it sit at very different layers. The lower one is firmware. Hardware virtualization must be switched on for each device, which on x64 hardware means Intel VT-x or AMD-V. The higher one is security policy. Where an organization's baseline controls the **Log on as a service** right through Group Policy or MDM, the right must include the built-in group `NT VIRTUAL MACHINE\Virtual Machines`, whose SID is `S-1-5-83-0`. The same group must not appear under **Deny log on as a service**. A policy that gets this wrong can block the Cowork workspace.

The reach of the virtual machine is easy to underestimate, because it extends to ordinary chat attachments. When the machine is absent, Claude can't read a Word document, an Excel workbook, or a PowerPoint deck that a user attaches in Chat. Chat can't show a preview of those files either, so people open them in their own applications.